A freelance developer has misplaced the secret for a key his client gave him, but he still has the key's ID. He asks the client's administrator whether a lookup by ID can recover the secret.

It can't. The Claude API's Admin API offers Retrieve API Key:

```
GET /v1/organizations/api_keys/{api_key_id}
```

This endpoint retrieves information about a single API key in the organization, looked up by its ID, but it never returns the key's secret value. It requires an Admin API key and is intended for programmatic key management, so the administrator can use it to inspect the key, not to read out the secret.

People who want to view or create their own API keys go to the API keys page in the Claude Console.